**Q: I'm new to MCP. What has to be in place for my slow tool calls to use the full Tasks extension?**

Two things line up in what SEP-2663 (created 2026-04-27) calls the canonical case: Model Context Protocol version `2026-06-30`, and a client that declares the `io.modelcontextprotocol/tasks` capability. With that pairing, the extension's full task lifecycle applies.

A task is an asynchronous handle that a server can return from `tools/call` in place of a final result, marked with `resultType: "task"`. The client polls with `tasks/get`, submits input with `tasks/update`, and signals cancellation with `tasks/cancel`. The server decides per request whether to create one. Declaring the extension under `2025-11-25`, or declaring only the legacy `tasks.*` capability under `2026-06-30`, does not enable the extension.